**Q: Does anything double-check the discrepancies the GL Reconciler finds before they end up in the report?**

Yes, a component called the `critic` does. In Anthropic's GL Reconciler managed-agent template, part of the anthropics/financial-services repository, a break is a mismatch between the general ledger and the subledger. The `critic` independently re-verifies each break against trusted sources. The order matters here: this check happens before the orchestrator hands the set of breaks to the `resolver`, which is the tier that holds the write tools and writes the exception report to `./out/`. Each break is therefore re-verified before the `resolver` receives it.